**Claude Code Guidelines heading in Anthropic's sample CLAUDE.md**

"Claude Code Guidelines" is the part of the sample project-level CLAUDE.md in Anthropic's guide "Scaling agentic coding across your organization" that lists the project's rules for Claude Code. It covers testing before commits, the language for new modules, API naming and the handling of secrets. For the sample project, a cloud task scheduler, it reads:

```markdown
## Claude Code Guidelines
- Always run tests before committing: `npm test`
- Use TypeScript for all new modules
- Follow our API naming convention: `/api/v2/tasks/{resource}`
- Security: Never commit API keys or database credentials in code
```